**Choosing a model at startup without a hand-kept table**

A developer maintains an internal writing assistant that lets staff pick among several Claude models. She keeps a spreadsheet of each model's input limit, output limit and supported features, and copies it into a config file. Whenever the list of models changes, the file goes stale and someone has to fix it by hand.

The Models API on Claude Platform makes the spreadsheet unnecessary. For every available model, it returns `max_input_tokens`, `max_tokens` and a `capabilities` object. Her application can read these values programmatically, use the two token fields for its limits, and check the `capabilities` object to discover what a given model supports before it shows a feature in the interface.